How much memory does one frame take? Olu, who builds a lecture-capture tool on Linux, needs that number to size his buffers for pictures coming out of Zoom, and he wonders whether he has to step over padding between rows.

The Linux reference in the partner-built Zoom plugin (anthropics/knowledge-work-plugins) says raw video from the Zoom Meeting SDK is YUV420 (I420) in contiguous planar format with no strides. The data consists of three planes:

- Y plane: `width * height` bytes
- U plane: `(width/2) * (height/2)` bytes
- V plane: `(width/2) * (height/2)` bytes
- Total size: `width * height * 1.5` bytes

For a 640x360 frame, Olu's arithmetic gives 230,400 bytes for Y and 57,600 bytes each for U and V, 345,600 bytes in all. Since there are no strides, he works from width and height alone, which `YUVRawDataI420` supplies through `GetStreamWidth()` and `GetStreamHeight()`.